`MCP_PROTOCOL_NEGOTIATION=legacy` is the opt-out for a default that Claude Code 2.1.299 introduced on October 14, 2026. In that release, MCP connectors in cloud sessions and in Remote Control began negotiating MCP protocol version 2026-07-28 by default on installs that fetch no flags. Setting the variable to `legacy` opts out of that negotiation.